Applications, clusters, cloud connections and team member roles all show up in the tool names of a Claude plugin built around Better Stack Uptime and Telemetry data. Three names refer to applications: `application`, `applications` and `create_application`. The other three are `clusters`, `create_cloud_connection` and `change_team_member_role`. The marketplace entry that carries all six is the Better Stack plugin for Claude.